**Marketing links with long tracking parameters keep failing in Claude's web fetch tool. I thought URLs could run to a couple thousand characters?**

The web fetch tool on the Claude API has a much lower ceiling: 250 characters. Anything longer comes back with the error code `url_too_long`, which fits your tracking links. Measuring the URL before you place it in a user message lets you catch this early.

A second input rule is worth checking at the same time. The URL must be well formed and use HTTP or HTTPS. A malformed address or any other scheme produces `invalid_tool_input`. Both errors arrive inside a 200 response, as the `error_code` of a `web_fetch_tool_result_error`, not as an HTTP failure of your request.